# Reference card: default limits in the Anthropic PHP SDK

A client created with a plain `new Client()` already has rules for how long it waits on the Claude API and how often it tries again. Each limit below is a request option, and the two time limits are expressed in seconds.

| Request option | What it governs | Default |
|---|---|---|
| `timeout` | A non-streaming request | 10 minutes |
| `streamIdleTimeout` | Silence on a stream that has already started | 5 minutes with no data |
| `maxRetries` | Extra attempts after the first one fails | 2 retries, so 3 attempts in all |

The two clocks are independent settings. Changing `timeout` addresses non-streaming calls, while a stream that goes quiet is governed by `streamIdleTimeout`.

**Failures eligible for a retry**

- Connection errors
- Timeouts
- 408 Request Timeout
- 409 Conflict
- 429 Too Many Requests
- 5xx server errors

**Response headers that steer retries**

- `x-should-retry` carries `true` or `false`. When a response includes it, the SDK obeys the header and disregards the status code, so a status from the list above is not retried if the header says `false`.
- `retry-after` sets how long the SDK pauses before the next attempt. Without it, the SDK uses a short exponential backoff, meaning a wait that grows from one attempt to the next.

**Overriding the retry count**

```php
use Anthropic\RequestOptions;

$client = new Client(requestOptions: RequestOptions::with(maxRetries: 0));
```

A value of `0` on the client disables automatic retries. A single call can ask for more, for example by passing `requestOptions: RequestOptions::with(maxRetries: 5)`.